**Compaction compared with a brand new context window**

An agent harness running Claude on a long task eventually clears the context window, the space that holds what the model is working with. Compacting the existing context is one way to continue. Starting a brand new window is the other, and Anthropic suggests considering it.

| | Compaction | Brand new window |
| --- | --- | --- |
| What Claude continues from | The compacted context | State that it finds on the local filesystem |
| What you supply | A harness that compacts | State files and prescriptive startup steps |

The case for starting fresh rests on a strength of Claude's latest models: they are extremely effective at working out state from the local filesystem, and they do especially well tracking state in git over multiple sessions. This makes a new window preferable in some cases, not all.

Discovery needs something to discover. Three kinds of record cover it: a structured format such as JSON for test results and task status, which spells out schema requirements for Claude; freeform notes for general progress and context; and git, which logs finished work and offers checkpoints to restore. A setup script such as `init.sh`, written during the first window under a prompt devoted to building tests and scripts, starts servers gracefully and runs the test suites and linters. Later windows, which iterate on a todo-list, then avoid repeating that work.

Tell the new window exactly how to begin:

```text
Call pwd; you can only read and write files in this directory.
Review progress.txt, tests.json, and the git logs.
Manually run through a fundamental integration test before moving on to implementing new features.
```

Here `progress.txt` holds the freeform notes and `tests.json` holds the structured test status.